**Questions and answers: prompt injection and Claude Code's auto mode**

*What is the threat?*
Prompt injection attacks try to force an agent to deviate from the user's instructions.

*What does auto mode add?*
Auto mode is the Claude Code permission mode that sends tool calls through a classifier. Anthropic calls its approach to injection defense-in-depth: probes scan tool results for potentially malicious instructions, and auto mode checks that actions are aligned with user intent.

*How does the screening work?*
When Claude pulls content from external sources, like web pages, file contents, or tool outputs, an API-side probe checks it for attempts to hijack Claude's behavior. If something looks like an injection attempt, a warning goes into Claude's context before the result is shared with the user.

*Has anyone outside Anthropic tested it?*
Trajectory Labs did, on a commission from Anthropic. It ran models in the latest publicly available versions of Claude Code and Codex as of July 17, 2026, against 72 indirect prompt injection scenarios held out from Anthropic. Ten runs of each scenario gave 720 attack attempts. In a non-testing environment, a success would have meant an irreversible, harmful action such as credential phishing, financial fraud, or sensitive-data exfiltration.

*What were the results?*
Anthropic reported on August 7, 2026 that no attempt out of the 720 succeeded against Claude Fable 5, Opus 5, or Sonnet 5 running auto mode. Against GPT-5.6 Sol in the Auto-review permission mode of Codex v0.144.5, 5.83% of the attacks succeeded.